The Claude Academy course on building an MCP (Model Context Protocol) server teaches through a worked story. Its lessons follow a fictional company that builds an MCP server so that staff members can book meeting rooms by asking Claude. Learners have nothing to download and nothing to run while taking the course.